A controller reviewing a custom manufacturer's costs wonders why the senior estimator spends so many hours copying numbers out of customer emails. The customer-inquiry-intake skill in the Claude for Manufacturing plugin gives an account of that work.

The skill describes an RFQ as a customer asking "what would this cost, and when could I have it?" It says make-to-order manufacturing has no standard format for such a request. As a result, the estimator's first job is always the same: extract the specs, quantities, dates and terms into a consistent shape, and work out what is missing. In the skill's words, that extraction is "mechanical, high-volume, and currently done by the most expensive person in the department."

The skill hands this first job to Claude, which fills one intake form and cites the file and page behind each field.